An event planner's assistant app needs current conditions for outdoor venues. Its developer, Owen, currently matches the word "weather" in user messages and pastes a forecast into the prompt, which breaks whenever someone phrases things unexpectedly.

Claude's tool use replaces that workaround by letting Claude decide when to request his function. Owen's server sends the message "What's the weather in San Francisco?" along with a tool schema for `get_weather`, which describes the function to Claude. Claude replies with a `toolUse` request that names `get_weather` and supplies the location parameter. Owen's server then runs its own function, fetches the weather data and gets a value such as "Sunny". Finally, the server returns that result to Claude. Claude only asks for the call, while the fetching itself happens in Owen's code.